Two people try the Claude login on a homebrewing recipe log in the same afternoon. One has never visited. The other made an account years ago under the address that the login now reports as verified. The developer needs a branch for each.

Both arrive with a `sub`, the ID token's per-app user identifier, that the site hasn't stored. Sign in with Claude, currently a Beta Service, leads to different handling:

- **No account has the email address:** the site presents its privacy policy and its own terms, then creates an account.
- **An account has the address and `email_verified` is `true`:** the site uses that account, and the returning brewer doesn't need to log in to it.

The branches end the same way. The back end stores the `sub` on the new or existing account, then starts its own session for the user.